**Have the writer ready before the key exists**

Know how a new key will be saved, and where it will land, before you create it. An administrator who is replacing credentials on a self-hosted Agent Proxy for Claude Code should line up the command or script that stores the key and verify its destination ahead of time. With those two things settled, the administrator can go on to issue the new Agent Proxy key and hand it to the prepared command or script.